**Q: Which endpoints exactly does the Claude Managed Agents data handling status cover? Sessions only?**

Sessions are one of three. The status applies to these endpoints:

```
/v1/agents
/v1/sessions
/v1/environments
```

The status has two parts. For zero data retention (ZDR), Claude Managed Agents is not eligible, except for self-hosted Managed Agents under Legacy ZDR. For HIPAA, it is not eligible, and that holds for all Managed Agents sub-features. One of those is dynamic workflows, the beta feature (header `managed-agents-2026-04-01`) that lets an agent write and start programs that run many agents. So the agents and environments endpoints carry the same status as the sessions endpoint, even though sessions are the stateful resources whose transcripts persist until you delete them.